The Claude API's beta Archive Federation Rule endpoint, `POST /v1/organizations/federation_rules/{federation_rule_id}/archive`, is idempotent. When it is called on a workload identity federation rule that is already archived, it returns the rule with its original `archived_at` timestamp instead of a new one. A federation rule is the authorization rule that binds an external OIDC identity to Anthropic.